**Is our Claude Sonnet 4.6 prompt library throwaway once we point the coding agent at Claude Sonnet 5? I was told every new model needs prompts written from scratch.**

Keep the library. Prompts written for Claude Sonnet 4.6 perform well on Claude Sonnet 5 out of the box, so the move doesn't call for a rewrite. Your use case also plays to the model's abilities, since coding and agentic tasks are particular strengths of Claude Sonnet 5.

Some behaviors do commonly need tuning. Response length on Claude Sonnet 5 follows task complexity, and adaptive thinking runs by default when a request has no `thinking` field, whereas Claude Sonnet 4.6 ran such requests without thinking. Run your existing prompts first, then adjust only where the results call for it.